To know which counts and affirmative defenses were actually pleaded, Claude is directed to read the complaint or counterclaim and any answer before drafting a civil element chart. The pattern jury instruction source that applies is loaded too, along with the governing statute where the claim is statutory. Deposition transcripts, declarations, produced documents and expert reports form the evidence corpus against which the elements get mapped. This loading list belongs to the civil mode of `/claim-chart`, a skill in the litigation-legal plugin of Anthropic's claude-for-legal repository.